The Pigment plugin for Claude ships with a set of named skills for working in a Pigment workspace. Among them are these six:

- `aggregating-view-data`
- `analyzing-pigment-data`
- `architecting-multi-application-solutions`
- `auditing-a-pigment-application`
- `building-a-full-application`
- `building-pigment-frames`

Their subjects range from totals in a View and analysis of existing data to planning, auditing and building applications and Frames, which are full-page, custom-coded visualisations.